**What an `IZoomVideoSDKShareAction` represents**

An `IZoomVideoSDKShareAction` in the Zoom Video SDK for Windows represents one specific share stream. It contains that share's status, its type and its rendering interfaces. The Zoom plugin's `video-sdk/windows` skill gives it as the reason screen share is handled differently from video: a user can have multiple share actions, a situation called multi-share, whereas each user has one video stream.

```cpp
user->GetVideoCanvas();          // video: one stream per user
pShareAction->getShareCanvas();  // share: canvas of one share action
```

The `pShareAction` pointer is supplied by the `onUserShareStatusChanged` callback.